**Where's the button to block a domain in Claude Tag?**

*Need to block a host for Claude in Slack. Steps?*

Blocks are added to a bundle through the same menu as allowed domains. You need the **Owner** role or the **Claude Tag Admin** permission.

1. Go to **Organization settings > Claude Tag**.
2. Under **Claude's access**, open the **Bundles** tab and open the bundle's page.
3. Click **Add** under **What's in it**, then choose **Domain**.
4. Select **Block** and fill in the fields.
5. Click **Block domain**.

Afterward the entry is listed under **What's in it** and carries a **Blocked** badge, which is how you recognize it later.